Claude Code's `language` setting, which chooses the default language of Claude's responses, reaches two other features as well. It sets the language for voice dictation and for auto-generated session titles. Dictation differs from responses in one respect: it has a fixed list of supported languages, while responses accept any language name Claude can read. With `language` unset, which is the default, session titles match the language of your conversation.